**Q: I'm fairly new to this. I gave Claude a link to a picture through the Messages API and got back a 403 that says `organization_media_urls_disabled`. Is my link broken?**

The link isn't what the error is about. On the Claude Messages API (`POST /v1/messages`), `organization_media_urls_disabled` (HTTP 403) means an admin of your organization has turned off URL sources in the Console. While that setting is off, a request cannot supply an image or a document by URL.

Two similar-looking codes mean other things. `media_download_failed` (HTTP 400) is the one for an image or document that could not be downloaded from its URL. `organization_url_fetch_disabled` (HTTP 400) means that Anthropic, not your admin, turned off URL image and document sources, the `web_fetch` tool and `mcp_servers` for the organization.